An Admin API key, or a principal-bound key (one acting as a User or Service Account) that has no Workspace, belongs to the organization itself in the Claude API. No other kind of key can be in that position. The beta organization API expresses it in the `BetaAPIKey` object, returned by Disable API Key, by setting the `scope` field to this value:

```json
{"type": "organization"}
```